Two workspaces on Claude Platform serve a recruiting software vendor. A nightly batch job summarizes job postings in one. The other powers a chat assistant and identifies the person behind each message. The developer wants to skip storage setup wherever that is safe, without losing sight of flagged messages.

Under Enterprise Frontier Safeguards (beta), the deciding factor is whether messages are sent with a user profile. A workspace that sends such messages needs a Case bucket, a bucket in the vendor's own cloud account where Anthropic writes readable Safety Cases and Transcripts. Without it, the vendor gets no Safety Cases for those messages.

The chat workspace sends user profiles, so the developer selects its bucket under **Safety Case and Transcript storage** in the Claude Console. For the batch workspace, a Case bucket is optional on Claude Platform, provided the Compliance API stays on. Other platforms may have different rules.